**Confirming that an MCP tunnel certificate was renewed**

After running the setup component's renewal for a Claude Enterprise MCP tunnel, whether through a Job on Helm or `renew-cert` on Docker Compose, check the log to learn the outcome. A server certificate still valid for over 30 days produces `not yet due for renewal; skipping`. The line that proves success is `certificate renewal completed successfully`.